Picture someone whose Claude prompt is blocked and who sees only "SCAN-4471". The string means something to the engineers who operate the scanner and nothing to the person who has to edit the prompt. A message saying which sort of material must come out lets that person correct the request without help. Claude Enterprise organizations that use Inference hooks control this wording themselves: their AI security server, the HTTPS service returning allow or deny verdicts, supplies it in `deny_reason`.